A freelance developer gave up on AI coding tools a while back because they only finished her lines and needed carefully crafted instructions. She is curious when experienced engineers felt that had changed.

Niklas Gustavsson, Spotify's Chief Architect and VP of Engineering, gave his own answer in the Office Hours interview with Boris Cherny. For his personal coding, he said, the real breakthrough was probably Opus 4.5, back in November/December. In his words, "It went from being this smart autocomplete to something that I could actually throw real problems at." He added that he did not have to do all that much prompt engineering. He told Opus 4.5 roughly what he wanted, and it did "a pretty damn good job at it." This is his account of his own work, hedged with "probably."